Result availability in the Claude API's Message Batches API lasts 29 days. The count begins when the batch, a group of Messages API requests submitted for asynchronous processing, is created, and not when it finishes processing. An application that wants the responses for longer than that should read them within the 29 days and keep its own copy.